An agent in Claude Managed Agents that calls a custom tool, or that needs a tool call confirmed, waits on your application: nothing else can supply the answer in those two cases. The session pauses for the call, and the pause is visible on its event stream. The `session.status_idle` event then carries a `stop_reason.type` of `requires_action`.